When an operator reports that an Elasticsearch cluster shows yellow or red status, has unassigned shards or is hitting allocation failures, the cluster needs a diagnosis. The Elastic plugin for Claude provides a skill that examines a non-green cluster, surfaces the one cause that is most likely and gives remediation for it. Its name is elasticsearch-cluster-health.